The kept-thinking check is a short test for Claude API compaction (beta). Hold a brief conversation with thinking on. Compact the older turns, leaving out at least one turn that contains a thinking block. Then send the compaction block, that kept turn and a fresh `user` message, in that order, with `thinking.block_binding.prefix_mismatch_behavior` set to `"error"` (beta header `thinking-binding-controls-2026-08-01`). Run all steps on one model that performs the prefix check, which tests thinking against its conversation; Claude Fable 5.1 is an example. A model that can't read a thinking block drops it without an error.